An architect runs design reviews over Zoom with an in-house sketching app, and she asks the firm's programmer to add a button that begins a collaborative session from inside the app. The programmer wants to know which call to make and what to pass to it.

The Zoom plugin in the GitHub repository anthropics/knowledge-work-plugins includes a zoom-apps-sdk skill, and its API reference sorts the methods of the Zoom Apps SDK (`@zoom/appssdk`) by category. Under Collaborate APIs it lists a single method, `startCollaborate(options)`, so that is the one to attach to the button. The documented call passes an options object with `shareScreen` set to `true`:

```javascript
await zoomSdk.startCollaborate({ shareScreen: true });
```

Before this line runs, the app needs `config(options)`, which must be called first because it initializes the SDK and declares the app's capabilities.